# How Claude Code Keeps a Session on Disk

A session in Claude Code is a saved conversation tied to a project directory, and its transcript is the file that holds it. By default the file is JSONL, meaning one JSON object per line, and it lives here:

```text
~/.claude/projects/<project>/<session-id>.jsonl
```

Claude Code builds `<project>` from the working directory path by replacing non-alphanumeric characters with `-`. Working in `/home/ana/shop` therefore gives the directory name `-home-ana-shop`. When the converted name runs past 200 characters, Claude Code cuts it to 200 and appends a hash of the full path, which keeps the directory name within filesystem limits.

A line in the file holds one of several things: a message, a tool use or its result, a record of a request that Claude Code sent the model, or a metadata entry. This format is internal and changes between versions, so a script that parses it directly can break on any release. The supported routes to session data are `/export` and the script interfaces: `claude -p` with `--output-format json`, `claude -p --resume`, hooks, and the Agent SDK.

Transcripts do not last forever. They age out under the retention sweep rules, with a default retention of 30 days, and the `cleanupPeriodDays` setting in `settings.json` changes that period.

Removing a background session does not remove its transcript. After `claude rm <id>` deletes a background session, the transcript is still on disk, and `claude --resume` can still reach the conversation.